**Why is input usage larger than the text I actually wrote?**

*I count my system prompt, user messages and tool results, but Claude API usage comes out higher. Thinking and prompt caching are both on, and I send assistant turns back unchanged.*

One thing missing from your count is the thinking blocks. These blocks hold Claude's reasoning from earlier assistant turns, and they get cached with the rest of the request content when you pass them back during tool use. When they are read from the prompt cache, they count as input tokens in your usage metrics. Include them in cost calculations and token budgets. To see the full input for a request, sum `cache_read_input_tokens`, `cache_creation_input_tokens` and `input_tokens`.